A developer at a knitting-supply store compares Claude Opus 5 with Claude Opus 5.5 by sending both the same yarn-substitution questions from a TypeScript script. The script changes nothing but the model name, so she considers the test even. It is not, because neither request states an effort.

Effort is the Claude API setting, `output_config.effort`, that controls how deeply Claude thinks. When a request leaves it out, the model's default applies, and the defaults differ: Claude Opus 5 runs at `high`, whereas Claude Opus 5.5, Claude Opus 5.6 and Claude Sonnet 5.6 run at `medium`. Her comparison therefore pits `high` against `medium`.

Adding one line to the `client.messages.create` call puts both models at the same level:

```typescript
output_config: { effort: "high" },
```

Choosing `"medium"` for both would even the comparison too.